A graduate student who writes simulation code hears that Anthropic has released a new model for general use. He opens Claude Code, Anthropic's agentic coding tool, on an older version and wonders what the model is and how to reach it.

The model is Claude Fable 5, introduced in Claude Code 2.1.170. Anthropic described it as "a Mythos-class model that we’ve made safe for general use." The company also claimed in that release note: "Fable’s capabilities exceed those of any model we’ve ever made generally available." That statement is Anthropic's own and dates from the 2.1.170 release. The instruction to users was to update to version 2.1.170 for access, which is the step the student needs. The announcement linked to https://www.anthropic.com/news/claude-fable-5-mythos-5.